A code reviewer looks at a colleague's Zoom bot and asks how the server can tell that an incoming event really came from Zoom.

The chatbot example in the Zoom plugin, a partner-built Claude plugin in the anthropics/knowledge-work-plugins repository, checks the webhook signature in `verifyZoomWebhookSignature(req)`. It reads two headers, rebuilds the signed string, and computes an HMAC-SHA256 hex digest with the webhook secret token stored in `ZOOM_VERIFICATION_TOKEN`:

```javascript
const signature = req.headers['x-zm-signature'];
const timestamp = req.headers['x-zm-request-timestamp'];

if (!signature || !timestamp) {
  throw new Error('Missing signature headers');
}

const message = `v0:${timestamp}:${JSON.stringify(req.body)}`;
const hash = crypto
  .createHmac('sha256', process.env.ZOOM_VERIFICATION_TOKEN)
  .update(message)
  .digest('hex');

if (signature !== `v0=${hash}`) {
  throw new Error('Invalid webhook signature');
}
```

The signed string begins with `v0:` and the expected signature begins with `v0=`. Missing headers throw an error, a mismatch throws an error, and a match returns `true`.